**Where tool output appears in the Claude Agent SDK stream**

After Claude calls `Bash` to run `npm test`, the Claude Agent SDK executes the command and returns the output to Claude for its next decision. An application can observe that output because the SDK yields a message with the tool result content following every tool execution. Inputs that a user streams in mid-loop show up under the same type. In both cases the message to look for is `UserMessage`.